**Separate discovery URLs and custom CAs for a federation issuer**

Sometimes an OIDC provider's discovery URL differs from its `issuer_url`, or the TLS verification of its JWKS (signing key set) fetch needs a custom CA. The Claude API's Create Federation Issuer endpoint for workload identity federation covers both cases within discovery mode. The differing location goes in `discovery_base`, and the PEM-format CA, limited to 8192 characters, goes in `ca_cert_pem`. Both are optional members of the `jwks` object whose `type` is `discovery`.